A staff accountant suspects that one token acquisition was recorded twice, and she also needs to know how many acquisitions were taxable. She exports a Cost Basis Inventory report (COST_BASIS_INVENTORY) from TRES Finance. The analysis playbook of the tres-report-analyzer skill, part of the TRES Finance plugin for Claude Code, tells Claude what to check on the raw_data tab. Her first worry is covered by a search for duplicate-looking entries, defined as rows with the same TX Hash, the same asset and very close timestamps. Her second is covered by a breakdown on the Is Taxable column, separating taxable from non-taxable acquisitions. Claude is also told to count total inventory entries, break them down by Is Internal Transfer, and total the quantity and cost across all inventory.